Part 4 of the interview in the ip-legal plugin's cold-start-interview skill (Anthropic's claude-for-legal repository) covers enforcement posture. The skill tells Claude to skip it entirely when the user's mix of IP areas includes no enforcement work, for example open source compliance plus patent prosecution with no trademark and no assertion work. When one of several areas does involve enforcement, such as trademark, and the others don't, Claude is to ask the enforcement questions only for the area that has it.